A customer's Recharge subscription, ShipStation shipment or Vitally account can be looked up while a support ticket is being worked. For example, a ticket asking about an order in transit could be checked against the ShipStation shipment. The Claude marketplace plugin that lists these three lookups is Zapier for Customer Support, which performs them by way of Zapier.